# How a non-lawyer gets an external response reviewed in the employment-legal plugin

These steps follow the consequential-action gate in the internal-investigation skill, part of the employment-legal plugin in Anthropic's claude-for-legal repository. The gate is a checkpoint that comes before any content meant for an external response.

1. **Identify the draft as external.** The gate covers an EEOC, DFEH or state agency charge response, a response to a plaintiff's-counsel demand letter, a regulator response, and any formal complaint reply.

2. **Expect a role check.** The skill tells Claude to read `## Who's using this` in `~/.claude/plugins/config/claude-for-legal/employment-legal/CLAUDE.md`. If the role is Non-lawyer, Claude is to ask whether an attorney has reviewed the response.

3. **If no attorney has reviewed it, take the brief the skill supplies.** It covers the allegation, forum and deadline; the findings by allegation, documents reviewed, witnesses interviewed and whether Upjohn warnings were given; unresolved evidentiary threads or credibility contests; what the proposed response says and implicitly concedes; open questions; and what could go wrong, namely privilege waiver, inconsistent factual statements or a missed affirmative defense.

4. **Find a legal professional if you lack one.** Contact your professional regulator for a referral service. The skill names the state bar in the US, the SRA or Bar Standards Board in England & Wales, and the Law Society in Scotland, Northern Ireland, Ireland, Canada or Australia. Elsewhere, use the jurisdiction's equivalent.

5. **Put the suggested questions to the attorney.** Is this the right theory? Are defenses being preserved? Should an outside firm take this over? What needs redaction or a privilege log?

6. **Confirm explicitly.** The skill tells Claude not to produce an external-response draft past the gate without an explicit yes.